**My Claude Managed Agents client works fine on the Claude API. After porting it to Amazon Bedrock, sessions sit idle partway through a task. What changed?**

A likely cause is a tool call waiting for approval. On the Claude API, calls from the agent toolset (the built-in tools) don't wait by default, so your client may contain no code for confirmations.

The Amazon Bedrock beta has different defaults. The agent toolset gets the `auto` permission policy, under which a call can wait, or `always_ask` where `auto` isn't available, under which every call waits. The session then waits without a time limit. Add handling that responds to each confirmation request, one confirmation per request, or that interrupts the session.